**Timing the connector list**

A network engineer at a Claude Enterprise organization has been timing with a stopwatch how long connectors take to appear in Claude for Word. She wants a measured figure.

Claude for M365 sends one to a custom OpenTelemetry collector. On `agent.query`, each turn's root span, `mcp.fetch_duration_ms` is the time in milliseconds the add-in spent reading the list of the user's Claude account connectors. The list is read in pages of up to 100 connectors, so the figure can cover several requests rather than one.

She should read it alongside `mcp.fetch_status`, which records how that read ended. With `no_auth`, meaning no Claude sign-in token was available, the duration is about 0 because no request is sent, which would pull an average down. With `not_attempted`, the duration attribute is absent.